A root fix, in hill-climbing a Claude-powered app on an eval, addresses the targeted failure behavior where it originates. It takes one of two forms: rewriting the section that causes the behavior, or adding the rule or capability that is missing. Rewording a single line is the approach it replaces. The reason to prefer a root fix is measurability, since a change needs an effect larger than the eval's noise floor to be judged on more than chance.